Vulnerability discovery remains a clear U.S. advantage over other global models, according to Booz Allen research cited by one of the company's executives. The executive also called it critical that the U.S. government can use cyber models to proactively harden against rapidly evolving threats. These remarks, included in Anthropic's announcement on November 30, 2026 that Claude Mythos 5.2 was available in AWS GovCloud (US), came from Brad Medairy, Booz Allen's president of national cybersecurity.